**Q: How does the Clinical Trial Forecast skill decide which parts of its report get the most space?**

A rule in its report style guide, `prompts/STYLE_GUIDE.md`, settles this. Clinical Trial Forecast is a skill in Anthropic's `anthropics/life-sciences` repository that estimates the probability that a registered clinical trial meets its goal and returns a cited report. Under the heading "Attention proportional to load", the guide tells Claude that space and prominence should follow whatever is load-bearing for the forecast's uncertainty. The mechanics of the simulation model are not the basis for allocating attention. An input that the uncertainty depends on heavily gets prominent treatment, while a modelling detail that carries little of that uncertainty gets little room.